An IT administrator at a mid-sized nonprofit, Fatima, is writing a short internal guide for staff. She wants the exact names of the tools Claude gets for doing single tasks in other apps, so the guide matches what is actually offered.

The Zapier connector for Claude lists five tools with "action" in their names:

```
discover_zapier_actions
inspect_zapier_actions
enable_zapier_action
execute_zapier_read_action
execute_zapier_write_action
```

Executing is split into two tools, one named for read actions and one named for write actions. The other three are named for discovering, inspecting and enabling. They sit alongside two things the Zapier listing says users can do: take one-off actions from chat, and choose which actions are enabled.